An installation setting, which says which members an organization-owned Plugin is for, can also be taken away. Removal covers the Plugin's own setting, either at the level of the whole organization or for one RBAC Group. In the Claude API this is done by sending a `DELETE` request to the setting's path:

```
DELETE /v1/organizations/plugins/{plugin_id}/installation_settings/{target}
```

That request reaches the beta endpoint named Remove Plugin Installation Setting.